**Three rules for one folder**

Sofia, a research scientist, keeps notebooks and notes under `docs/`. To be thorough she wrote a separate Claude Code permission rule for every way a file might be changed:

```text
Write(docs/**)
NotebookEdit(docs/**)
MultiEdit(docs/**)
```

None of the three does what she intended. Claude Code checks file permissions against `Edit` and `Read` rules only and never consults a path rule naming `Write`, `NotebookEdit` or the legacy `MultiEdit`. From v2.1.210 it warns that these rules are "not matched by file permission checks".

A single rule replaces all of them, because `Edit` rules cover all file-editing tools:

```text
Edit(docs/**)
```

Sofia makes the change at the rule's origin, which the full warning names in parentheses and which `/permissions` shows when she selects the rule. Bare tool-name rules such as `Write`, with no path, can stay as they are.